**Questions and answers: marketing and growing Respiro**

Respiro is the iOS stress management app that Kostiantyn Vlasenko began for the Built With Opus 4.6 Claude Code Hackathon. The answers reflect Anthropic's profile of him dated May 1, 2026.

**How did Respiro measure its users?**
Vlasenko used Amplitude for analytics. Claude did more than integrate Amplitude's basic SDK (software development kit): it set up full user funnels, retention metrics, and tracking for daily and monthly active users.

**Who produced the marketing content?**
Claude wrote Vlasenko's blog posts and helped him create TikToks.

**Which growth strategy came from Claude?**
Claude proposed reaching out to psychologists and mindfulness practitioners, who could recommend Respiro to their clients. Vlasenko said he never would have thought of it. He tried the strategy, and practitioners started recommending the app.

**Which Claude feature did Vlasenko think was overlooked?**
He named vision capabilities as Claude's most under-appreciated feature. "You send Claude a screenshot to analyze and it tells you what it sees. Then you use this to have Claude guide you through even the most complex UX," he explained. His example was creating an API token on Meta, where he had been getting lost in the interface.

**What was planned for the next release?**
Voice-guided practices and motion exercises were under construction as of May 1, 2026. They were part of work that followed a roadmap Claude had helped Vlasenko write.

**How much time was he putting in?**
He was logging seven or eight hours of coding sessions after his regular workday ended.